Switching to a smaller model tops the savings estimates for a fantasy-football digest built on the Claude API, ahead of lower effort and prompt caching. The developer plans to start at the top and bundle all three into one pull request.

Both parts of the plan should change. The ranking by expected savings decides only which levers make the shortlist and where the eval budget goes. The order of application is fixed: free wins first (changes such as caching, which cut cost without lowering quality), then effort and budgets, then model choice. For the digest that means caching, effort, and the model swap last.

Each lever also gets its own diff, which is applied and measured before the next one. A bad change can then be reverted cleanly, and any shift in cost or quality belongs to a known lever.